A plain field has no way to signal that nothing arrived, and for that reason replies are checked at read time in the Anthropic SDK for Rust. The general client-library rule of not rejecting a response is replaced by this check for generated types. Hand-written helpers layer no further checks on top, and one that runs for a long time is lenient in what it reads. When the spec turns a field required on a type that has already been released, the place for that field is `kept_optional`.